**Example deny call in the Claude Enterprise Admin API**

The deny endpoint for spend limit increase requests is called with a POST, the request's `slir_` ID in the path, and an Admin API key with `write:spend_limits` in the `x-api-key` header:

```bash
curl -X POST "https://api.anthropic.com/v1/organizations/spend_limit_increase_requests/slir_01AbCdEfGhIjKlMnOpQrSt/deny" \
-H "x-api-key: $ANTHROPIC_ADMIN_KEY" \
-H "content-type: application/json" \
-d '{"suppress_notification": true}'
```

This command denies the member's pending request for a higher limit, and the body tells Anthropic not to email the member about it. The API is in public beta for Enterprise organizations with usage credits enabled.